Claude for Teachers is an offering from Anthropic for educators who teach at the K-12 level in the United States. Anthropic announced in its changelog on claude.com that Claude for Teachers is now free for these educators, on the condition that they are verified. A verified US K-12 educator receives premium Claude capabilities, a library of teaching skills, and a link to evidence-based curricula at no cost.